A data engineer named Wen plans to rename a column in a warehouse table at a hospitality group, and he needs to know where that column comes from and what depends on it before he touches it. What he needs is lineage, the trail showing how data flows from one place to another. DataHub's MCP server, offered through the DataHub plugin in the Claude marketplace, can trace lineage at both the table level and the column level. The column level matters to Wen because his change affects a single field rather than a whole table. Two of the server's tools concern lineage:

```
get_lineage
get_lineage_paths_between
```

With the DataHub plugin added to Claude, these tools are among those an AI agent has available for tracing how Wen's data is connected.